Picture an approval prompt still open on one screen after a second client has allowed the same Claude Managed Agents (beta) tool call. The TypeScript reference custom tool loop cancels the stale prompt, since its step is no longer needed. Cancellation is per task: steps run concurrently, each identified by its step name and call ID and each controlled separately. For this to work, the two functions the developer supplies, `approvedByUser` for prompts and `callTool` for execution, should halt when the `AbortSignal` they are given fires. That signal comes from the task's `AbortController`.